**Update Bundle endpoint (Claude Tag, beta)**

Update Bundle belongs to the beta Claude Tag organization API within the Claude API. It is a `POST` request with the Bundle's identifier in the path:

```
POST /v1/organizations/claude_tag/bundles/{bundle_id}
```

The call changes a Bundle's name, its description, or its instructions. A Bundle is a named set of access that Claude can use in a Slack channel or workspace. Some Bundles are managed in claude.ai, and the endpoint answers an update of one of those with HTTP 400.